**Splitting policy alerts by kind of session**

Gustavo builds dashboards for a publishing house's IT group. He wants one chart for policy problems in coding work and another for problems in the Claude tab, and he wants to tell which session triggered each alert.

The Claude Desktop event `desktop_local_policy_check_failed`, sent to the collector when a policy limit is missing from the Claude Code managed settings on a device, carries both details:

* `tab` is `code` for a Code session, or `cowork` for a session in the Claude tab.
* `session_id` is Claude Desktop's ID for the session that got the answer from Claude Code.

Gustavo groups by `tab`, remembering that the Claude tab appears as `cowork`, and lists `session_id` in the detail view. The event arrives only if `otlpEndpoint` is set and `otlpDesktopLogLevel` isn't `off`. The check requires Claude Desktop 5.1231.0 or later.